An admin finishes the access step, looks through the organization's workspaces, and finds that none has the safeguards enabled. Nothing has gone wrong. That step works at the organization level, where it switches on the Compliance API, and it enables the feature in no workspace. What remains is for someone with the Organization Admin role to enable it workspace by workspace in the Claude Console. This is the expected sequence for the Enterprise Frontier Safeguards (EFS) beta on Claude Platform.